**Xcode's console shows the start of Claude's reply over and over, a bit longer every time. Did I break streaming?**

Nothing is broken. In Claude for Foundation Models, the beta Swift package for Apple's Foundation Models framework (OS 27 betas), `streamResponse(to:)` on a `LanguageModelSession` yields cumulative snapshots. Every element holds all the text generated up to that moment, not a delta with only the new words. This loop therefore prints a growing copy of the response on each pass:

```swift
let stream = session.streamResponse(to: "Summarize today's top science stories.")
for try await partial in stream {
  print(partial.content)
}
```

When you display it, overwrite the previous text with `partial.content`. Appending would repeat everything that was already shown.